**The `RuntimeError` check in the Cookbook data analyst agent**

`RuntimeError` is what the Claude Cookbook data analyst agent for Claude Managed Agents raises when `report.html` is absent from the session's file list. The Python check runs before any download is attempted. Its message includes every filename the list did contain, which shows what the session actually holds. Here `outputs` is the result of the beta Files API call scoped to the session.

```python
outputs = client.beta.files.list(scope_id=session.id, betas=["managed-agents-2026-04-01"])
report = next((f for f in outputs.data if f.filename == "report.html"), None)
if report is None:
    raise RuntimeError(f"report.html not found. Files: {[f.filename for f in outputs.data]}")
```